Fresh drafts of stadium concession reports keep arriving every Sunday, though the intern who built the report agent finished his placement a month ago and lost his Google Cloud access that day.

The agent runs on Claude Models on Google Cloud (Anthropic managed) as a scheduled deployment, a Claude Managed Agents beta feature that starts sessions on a cron schedule. On this platform a deployment keeps running after its creator's Google Cloud access is revoked, so the team has to stop it explicitly, by pausing or archiving it. Pause suits the case where someone may take the reports over, since it can be undone. Archive ends the schedule permanently and blocks further changes. In Python, one of these does it:

```python
client.beta.deployments.pause(deployment.id)
client.beta.deployments.archive(deployment.id)
```